`cache_creation_input_tokens`, `cache_read_input_tokens` and `input_tokens` are the three fields in a Claude API response's `usage` object that describe prompt cache activity. The first counts tokens written to the cache on this request, which carry a write premium of about 1.25×. The second counts tokens served from the cache on this request, billed at a reduced read price that differs by model. The third, `input_tokens`, counts tokens that were not cached and were processed at full price.